# Troubleshooting: a Managed Agents async-tools turn ends at the wrong time

These entries cover Python clients that read events from a Claude Managed Agents session created with `async_tools={"type": "enabled"}`. A turn is the work that follows one `user.message`.

**The second turn returns immediately.** A client that replays the event history meets the idle event that closed the previous turn and treats it as the end of the new one. Before sending the message, add the earlier idle events to the set of handled IDs:

```python
for event in client.beta.sessions.events.list(session.id, types=["session.status_idle"]):
    seen.add(event.id)
client.beta.sessions.events.send(session.id, events=[message])
```

**The loop exits while calls still need answers.** Check whether it stops at every `session.status_idle`. An idle whose `stop_reason.type` is `"requires_action"` means keep reading. Only an idle with any other stop reason, or a `session.status_terminated` event, finishes the turn.

**The loop exits on `session.error`.** The agent calls its tools from scripts that run on Anthropic's servers, and those scripts can stay open after an error event. Print or log `event.error.message` and continue with the next event.

**The turn ended sooner than expected.** Look at `stop_details` on the idle event. When it is present, the stop was early, a refusal being one example, and `event.stop_details.type` says which kind.

**The stream closes in the middle of a long call.** The server can end a stream with no error after several minutes without an event. An ended stream is not an ended turn, so wait one second, open a new stream and read the history for missed events. Do the same after an `anthropic.APIError`, with the exception below.

**The client retries a rejected request endlessly.** Re-raise four status codes instead of reconnecting:

```python
except anthropic.APIError as error:
    if getattr(error, "status_code", None) in (400, 401, 403, 404):
        raise
```